**Pyright LSP (Claude Code plugin)**

Pyright LSP is a plugin listed in the Claude marketplace. It integrates Pyright, Microsoft's Python static type checker, into Claude Code. The listing calls Pyright high-performance and summarizes the plugin in one line: "Python language server (Pyright) for type checking and code intelligence". "Static" here means that the types in Python code are analyzed without runtime execution, so the program does not have to run to be checked.